CA revocation on a Claude Enterprise MCP tunnel takes effect at once: requests fail immediately on any install that still uses that certificate authority (CA), until an Owner adds it again or you replace it. When removing an install, leave each CA whose fingerprint you recorded for a remaining install or added host, and any new CA that one of them still has to move to. Give the Owner the departing install's other fingerprints to match and revoke under **Certificates**.